**A direct address for a newly created agent**

Devon, who builds software for a property management firm, has just created an agent that drafts replies to tenants. He has its ID and wants a web address that opens that one agent.

The CMA API reference in the launch-your-agent Claude Code skill gives this Console deep link for an agent in Claude Managed Agents (CMA):

```
https://platform.claude.com/workspaces/<workspace>/agents/<AGENT_ID>
```

Devon replaces `<AGENT_ID>` with the ID returned when the agent was created. He replaces `<workspace>` with the workspace that his API key belongs to, because every object created with a key lands in that key's workspace. Until the workspace is known, the skill uses `default`, which resolves when the key lives in the default workspace.

The reference marks this agent link as "confirmed in use". It marks its links for a single session or deployment as needing confirmation on first click.